No separate Claude account is required in Claude for Government, because your agency sets up Claude Desktop and your work account gets you in. Most of the first sign-in takes place in the browser: you type your work email, complete your agency's usual sign-in, and acknowledge the system-use notification. You then compare the browser's code with the pairing code Claude Desktop displayed and, if they match, select **Approve**. The whole sequence begins when you open Claude and choose **Sign in with your organization**.